**Q: I've already set up a bunch of my own workflows in Zapier. My understanding is that Claude can reach those just by me chatting with it. Is that correct?**

It is. Anthropic's May 1, 2025 announcement of Integrations, its feature for connecting apps and tools to Claude, says the Zapier Integration lets Claude access your custom workflows through conversation. Claude can also access the apps that Zapier links together: Zapier connects thousands of apps through pre-built workflows, automating processes across your software stack. Anthropic's examples were Claude automatically pulling sales data from HubSpot and preparing meeting briefs based on your calendar.